**Q: We've built evals for years and mostly track accuracy. If my agent gets the right answer, why look at anything else when evaluating a tool?**

A correct answer can hide a tool that is inefficient to use. The sample report in the Claude Cookbook "Tool evaluation" notebook (September 10, 2025; its Python agent loop sets `model = "claude-sonnet-4-6"`) shows this with a calculator tool. Three tasks were all marked correct, yet their cost differed:

- Sphere surface area: 7 calculator calls, 20.41s
- Population standard deviation: 10 calls, 28.69s
- pH of a solution: 16 calls, 38.37s

Accuracy alone treats the three as identical. The call counts and durations reveal trial and error, and the agent's feedback pointed to unsupported functions and missing documentation. Read tool-call counts and task durations alongside accuracy.